**Attaching files to a web form with Claude's browser use tool**

Files for a page's file input can have two origins in the Claude API's browser use toolset (`browser_toolset_20260801`). Those on the filesystem where your browser executor runs are listed in `paths`, and documents your application staged are listed in `document_ids`. A call may supply both, but it cannot omit both. The file-input element itself is given by reference, as a `RefTarget` in `target`. This capability is the `file_upload` member, which Claude is offered only after the toolset's `configs` sets its `enabled` field to `true`.